**Questions and answers on AI adoption at TAMKO Building Products**

TAMKO makes asphalt roofing shingles and uses Claude across the company. These answers reflect what Chairman and CEO David Humphreys told Anthropic.

**Who leads adoption in the plants?**
TAMKO turned its Six Sigma black belts into AI and Six Sigma leads. Six Sigma is a data-driven quality discipline that has long been part of the company's culture, and Humphreys said the black belts, who are mostly quantitative people, were the best equipped to drive AI. The company's AI Operations Task Force goes plant by plant, working with engineers and operators.

**How much training do employees get?**
The range runs from two hours for the basics up to about 40 hours for those who build with Claude Code. TAMKO also holds lunch and learns every two weeks, plus a session each month for its most advanced users.

**How does TAMKO know the effort is paying off?**
Humphreys points to the plants and the balance sheet. Uptime is five points higher, millions of dollars have come out of inventory, a new shingle was developed in half the time, and there is a plant TAMKO doesn't have to build. Three software tools were retired because Claude now does their work.

**What does Humphreys tell other CEOs?**
His advice opens: "Commit to it, burn the ships, and don't look back." He says to assign dedicated people, connect data first, target the most important problems, celebrate wins loudly, and share what works between teams. He adds a caution: "Don't automate a bad process; fix the process first."